**Q: I'm new to OAuth and building my first Zoom integration. If a token has gone bad, can I always just refresh it, whether it expired or got revoked?**

Not according to the authorization validation flow in the Zoom plugin's Authorization Patterns reference, which treats the two cases differently. The plugin is a partner-built Claude plugin in the anthropics/knowledge-work-plugins repository. Step 1 of its flow, "Check Token Validity," asks two questions. If the token is expired, the app can refresh it or re-authenticate. If the token is revoked, the only path given is to re-authenticate; refresh is not listed for that case. This check comes first in the four-step flow, ahead of validating scopes, checking resource permissions and executing the operation.